**Q: I'd like to try two different follow-ups from the same conversation with Claude. Can the SDK message thread helper branch, and will the branches interfere with each other?**

Fork the thread. In the message threads beta (`message-threads-2026-08-12`), where the Claude API holds the conversation between requests, the helper's `thread.fork()` copies the conversation, the fields and the request options. C# and Go call it `thread.Fork()`, PHP `$thread->fork()` and Ruby `thread.fork`.

```python
branch = thread.fork()
```

That Python line sends nothing to the API. The fork's first turn uploads the full conversation in a new create request, the kind of request that starts a server-side thread. From then on the two threads are independent, so each can carry its own follow-up.